Tenants of an apartment management company report repairs through a chat assistant built on Claude Fable 5.2, and threads stay open for weeks. On Tuesday the developer rewrites the description of the work-order tool and deploys it everywhere. New chats work, but replies in older threads come back as 400 errors.

The likely cause is the prefix check. On Claude Fable 5.2, a request that fails this check gets a 400 error, and a stored conversation can fail it when it is resumed after `system`, `tools`, or an earlier message has changed. The edited description changed `tools`.

The fix is to apply such edits to new conversations only, so open threads keep the values they began with. The same rule covers the system prompt and the notes and rules that agents carry, including lines being removed.